**The `compaction` parameter and `compact-2026-09-04` header on a thread**

The `compaction` parameter belongs to compaction on demand, which message threads (beta, Claude Messages API) don't support. Setting it on a request that has `thread` produces a 400 error. The same error follows when the request sends a `compaction` block carrying a `signature`, something only compaction on demand adds. The feature's beta header is treated differently: `compact-2026-09-04` can still be sent on a thread.